**How to authenticate the Anthropic SDK with federation environment variables**

This procedure configures Workload Identity Federation (WIF) so that the Anthropic SDK obtains a token with no constructor arguments. Under WIF, the SDK sends your identity provider's JWT to `POST /v1/oauth/token` using the RFC 7523 `jwt-bearer` grant and gets a short-lived Anthropic token back. You supply variables, and the SDK writes the request.

1. Set `ANTHROPIC_FEDERATION_RULE_ID` to the `fdrl_...` ID of your federation rule.
2. Copy your organization's UUID from the Organization settings page in the Claude Console into `ANTHROPIC_ORGANIZATION_ID`.
3. Point the SDK at the JWT. When the token lives on disk, put its path in `ANTHROPIC_IDENTITY_TOKEN_FILE`. The SDK opens that file again for every exchange, so a projected token that rotates is always read in its current form. When your platform delivers the token as an environment variable, place the JWT string itself in `ANTHROPIC_IDENTITY_TOKEN`.
4. Remove old credentials. Either `ANTHROPIC_API_KEY` or `ANTHROPIC_AUTH_TOKEN` overrides federation completely. Unset them, because an empty string can still hold its position in the credential precedence chain.

```bash
unset ANTHROPIC_API_KEY ANTHROPIC_AUTH_TOKEN
export ANTHROPIC_FEDERATION_RULE_ID="fdrl_..."
export ANTHROPIC_ORGANIZATION_ID="<organization UUID>"
export ANTHROPIC_IDENTITY_TOKEN_FILE="/var/run/secrets/anthropic.com/token"
```

The rule ID, the organization ID and one token variable must all be present before this path turns on. The SDK reads `ANTHROPIC_WORKSPACE_ID` as well, although its presence or absence has no effect on whether the path activates.